**Q: I came across the abbreviation ZDR while reading about Claude Platform. What does it stand for, and do ordinary calls that just ask Claude for a reply qualify?**

ZDR stands for zero data retention, and ordinary calls are eligible. The Messages API is listed as eligible for ZDR, and the item covered is described as standard API calls for generating Claude responses. Those are the requests you send to the `/v1/messages` endpoint, where you pass a conversation and receive Claude's reply.

One condition comes with that status: restrictions apply to a group called Covered Models. The full status therefore reads "Eligible (restrictions apply to Covered Models)", so check whether the model you plan to call belongs to that group.